Consider a model, effort and thinking setup for a Claude API workload that passes the quality bar and respects the limit on the second wait, the extra latency measure, yet costs more per task than the cost limit allows. A measured latency search can't choose it. Failing quality, or breaking a second-wait limit where one exists, would exclude it just as surely. Only a setup that meets all three conditions with its combination of changes switched on is called eligible.